**`next_page_token` in the Zoom REST API skill**

`next_page_token` is the pagination method recommended by `build-zoom-rest-api-app`, a reference skill for the Zoom REST API in the partner-built Zoom plugin of the GitHub repository anthropics/knowledge-work-plugins. The skill's Quick Reference answers the question "How do I paginate results?" with "Use `next_page_token`" and links to the Common Issues file, `troubleshooting/common-issues.md`. Among its key learnings, the skill describes the alternative, `page_number`, as legacy and being phased out.